**What lives in the Claude prompt cache, and for how long?**

*Experienced with inference stacks. What exactly is held between cached requests, and should caching be off under ZDR?*

Leave it on. Prompt caching on `/v1/messages` is fully eligible for zero data retention (Legacy ZDR and the beta Enterprise Frontier Safeguards ZDR) and for HIPAA readiness in the Claude Messages API.

Two things are held: KV cache representations and cryptographic hashes. Both stay in memory for the cache's time to live (TTL) and are promptly deleted once it expires. Your prompts and Claude's outputs are not stored.

Under Legacy ZDR, the eligibility reaches a Covered Model (one that otherwise requires 30-day retention) only if your organization qualifies for that model. Cache diagnostics (`diagnostics`) is rated separately: qualified for ZDR and not HIPAA eligible.